Several times a day, Priyanka sends small copy fixes to her company's private marketing-site repository from VS Code. Each time she runs `/ship`, the Claude Code command that opens and reviews a pull request, a card asks for permission to commit and push, and she always gives the same answer.

VS Code can show a third option on that card: **Allow, and don't ask again**. It requires Claude Code v2.1.347 or later. Picking it continues exactly as **Allow** does, so `/ship` commits, pushes, and opens the pull request, and Claude reviews the change. It also saves a `Ship` allow rule for that repository in her user settings.

Months later, when she starts making riskier changes there, Priyanka wants the question back. She opens `/permissions` in Claude Code and removes the `Ship` rule, and after that she is asked again.